**Q: A coworker told me Claude in Google Slides can point out when things on a slide are sitting on top of each other. Is that true, and what else does it handle?**

Your coworker is right. Flagging overlapping elements is one of the jobs of Claude for Google Slides, which belongs to Claude for Google Workspace, an add-on in beta. It has two other abilities. It builds slides from your slides layout, and it edits what you have selected. So you might have it build new slides from your layout, select an item you want revised and ask for an edit, and rely on its flags to find elements that overlap.